**Code review: a Python lookup that passes the wrong ID for a Claude Tag Bundle target**

A pull request for a Claude Enterprise organization adds a function that checks whether a Claude Tag Bundle is attached to a Slack channel. It uses the Python SDK and the Claude Tag API, which is in beta under the header `experimental-claude-tag-2026-10-21` and is open to Claude Enterprise organizations only.

```python
def get_attachment(client, slack_channel_id, bundle_id):
    return client.beta.organization.claude_tag.bundles.targets.retrieve(
        slack_channel_id,
        bundle_id=bundle_id,
    )
```

**Comment 1, blocking.** The first argument must be a target ID. A Bundle target is the record of one Bundle attached to one Slack channel or Slack workspace, and it has an ID of its own. That ID is opaque and is never the channel's or workspace's ID, so `slack_channel_id` is the wrong value here. Use the ID that the API gave the target.

**Comment 2, keep as written.** Passing `bundle_id` is correct. The target doesn't carry the ID of its Bundle, so any request for a target names both IDs. Callers should store them as a pair.

**Comment 3, suggestion.** Saving the pair is safe over time. A given Bundle and a given channel or workspace always produce the same target ID, including after a detach followed by a new attach.

The corrected call puts the target ID first, by position, and the Bundle ID in the keyword argument:

```python
client = anthropic.Anthropic()

target = client.beta.organization.claude_tag.bundles.targets.retrieve(
    "btgt_011CZkZpBv9yQd6wKhAr8MnU1CZkZwPd5fSj8tMxUr3ZcH",
    bundle_id="capp_011CZkZjLP1cWxj5EtMmdgbq",
)

print(target.type)
```